Simulating a full day of elevator traffic takes about six minutes, and a developer at a building-systems company wants Claude to start the simulation and wait for the result in one step.

That single step won't fit through an MCP tunnel in Claude Enterprise. A tool call there can run for up to 240 seconds, or four minutes, under the size and timeout limits for connectors. At roughly 360 seconds, the simulation is two minutes too long, so the MCP server's tool has to be designed so that each call finishes within 240 seconds.

Staying under the ceiling doesn't guarantee completion. The tunnel client's connections close routinely, which can fail any call in progress, and long calls carry more of that risk. The simulation tool should therefore also be safe to call more than once.